**The Rebalance Rationale Memo: purpose and structure**

Claude for Financial Advisors is a plugin from Anthropic that supplies financial advisors with ready-to-run workflows for Claude Cowork. One of its skills, portfolio-rebalance-review, includes a template for documenting why a client's portfolio is being rebalanced. The file is `skills/portfolio-rebalance-review/templates/rebalance-rationale-memo.md`, and its "Prepared by" field reads "Claude draft — for advisor review". The memo is therefore a draft until the advisor has gone through it.

The template runs in this order:

1. Client Objective & IPS Reference
2. Trigger for Action
3. Adjustments & Rationale
4. Tax & Cost Considerations
5. Alternatives Considered
6. Client Restrictions Honored, followed by Open Data-Quality Items, numbered 6a
7. Approval

The first section anchors the memo to the client's IPS, or investment policy statement. It records the stated objective or risk profile, for which the template's sample entry is "Moderate Growth, 70/30, ±5% bands". It also records the date of the IPS and the date of its last review. A final line names the governing reference for the figures in the memo, and the template requires that name to match exactly how the Data Note in the drift analysis labels it.

The last section is a table of role, name and date. One row is for the advisor, and a second is for a reviewer or CCO (chief compliance officer) if one is required. Below the table, a closing line reads "Retain per firm books-and-records policy (Rule 204-2)."

Anthropic describes the plugin as educational and operational support for advisors, not investment, legal, or tax advice.